**Q: Which signing algorithms should my JWT library allow for Claude Tag tokens? Can I leave the list open?**

Allow exactly one: ES256. The identity tokens that Claude Tag presents through Federated agent access are JSON Web Tokens (JWTs) signed with ES256 only, so there is no reason to leave the list open. The token's `alg` value names its signing algorithm, and your verifier should reject any other value, including `none`. Verify the ES256 signature against the public keys at `https://identity.anthropic.com/agents/jwks.json`. A good signature shows only that Anthropic issued the token, so also check the `sub` or `tenant` claim to confirm that it belongs to your organization.